Safety Case files and your team's responses expire after 2,555 days, roughly 7 years, in a customer-owned Amazon S3 bucket for Enterprise Frontier Safeguards (EFS, in beta), unless you choose another number. The period can be as long as 9,999 days. It is controlled by the only value in the setup file that you can set yourself, called `ReviewExpiryDays` in the CloudFormation template and `review_expiry_days` in the Terraform file.